**Can I follow Anthropic's general EFS pages on Transcripts and Safety Cases as written? We call Claude through Google Cloud's Agent Platform.**

Don't assume they match your setup. The other Enterprise Frontier Safeguards (EFS) pages are written about the Claude Console, not Agent Platform. For EFS on Agent Platform, which is in beta, take your questions on four topics to your Anthropic account team: storage, keys, Transcripts and Safety Cases.

That team also grants EFS access and supplies the setup guide, so you can raise these topics in the same conversation. If you have no account team, the Anthropic sales team is your starting point for getting EFS set up.